The installation guide template in Anthropic's "The Complete Guide to Building Skills for Claude" has four steps. First, download the skill by cloning the repo or taking a ZIP from Releases:

```
git clone https://github.com/yourcompany/skills
```

Second, install it by opening Claude.ai > Settings > skills, clicking "Upload skill" and selecting the zipped skill folder. Third, enable it by toggling the skill on and ensuring the MCP server is connected. Fourth, test it by asking Claude: "Set up a new project in [Your Service]".